"Introduction to Evals" on Claude Academy has a conditional prerequisite: take Claude Platform 101 first, unless you can already call the Messages API and read the response. A learner who has both of those skills can start directly. The evals course works with prompts that run as a single call to the Messages API, and an eval in it is a test on your own cases.